A shirt selling well in medium and never in XL appears healthy when viewed as one product, and a stockout at a single location vanishes inside a total across locations. To keep both problems visible in Shopify data, sales rate (velocity) is computed for each variant, and locations are added together only when the owner sells out of one shared pool. Both practices belong to the inventory-planner skill in Anthropic's Small Business plugin.